**`asc` and `desc` on `GET /v1/sessions`**

`asc` and `desc` are the two values of the `order` query parameter on `GET /v1/sessions`, which lists Claude Managed Agents (beta) sessions. Both sort by creation time. `desc` places the newest session first and applies when `order` is omitted, while `asc` starts with the earliest-created session. A `page` cursor encodes the `order` that produced it, so the direction has to stay the same while that cursor is in use.